The Word path is a delivery route in k12-lesson-differentiation, a skill in Anthropic's anthropics/k12-teacher-skills GitHub repository that adapts an existing lesson into tiered versions for students below, at and above proficiency level. On this path every document the skill produces is an editable Word file. No artifact is created and no Claude Doc is created. The instructions for the path are kept in `plugin/skills/k12-lesson-differentiation/rendering/docx.md`.